Magdalena Horvat meant to give a marketing colleague $500 a month, sent `"amount": "500"` while approving the colleague's request, and saw a limit of five dollars appear. The cause is the unit. In the Claude API's Approve Spend Limit Increase Request endpoint, the `amount` body parameter is the new per-user spend limit as a string holding a non-negative integer in minor units of the currency, which means cents for USD. Five hundred dollars is therefore written as `"50000"`:

```json
{
  "amount": "50000",
  "period": "monthly"
}
```

The value is quoted because it is a string, and it carries no decimal point because it counts whole cents. It states the resulting limit itself, so it is the full new cap for that member.